During a review of an inventory agent, an engineer finds a database password pasted into the standing prompt. The team normally freezes the prompt for sessions in progress so that the agent's earlier reasoning stays usable, and someone suggests cleaning it only for new sessions.

Freezing is the usual practice with Claude's preserved thinking, where the Claude API's prefix check expects the history before each replayed `thinking` block to be unchanged. It doesn't apply to a secret, injected text or personal data that must be deleted. Such text should stop being sent.

The engineer removes the password from `system` and `tools` in running conversations too, then deletes all of those conversations' thinking blocks, since each can repeat the text and can't be read or edited. Setting `prefix_mismatch_behavior` to `"drop_block"` is not enough, because it leaves those blocks in the stored history.